A technical writer named Tomás has been asked to add one sentence to an onboarding guide. New hires keep seeing an unfamiliar vendor name among the connectors on the Claude marketplace, and they want to know what kind of system sits behind it.

The name is CloudBees Unify. According to the marketplace listing for the CloudBees Unify MCP Server, it is "a DevSecOps platform for building, releasing, and securing software." DevSecOps joins the words development, security and operations, and the description names three activities: software gets built, released and secured there.

Tomás should keep two things apart in his guide. CloudBees Unify is the platform, and the CloudBees Unify MCP Server is the connector that gives an AI agent direct access to it. He writes: "CloudBees Unify is a DevSecOps platform used to build, release and secure software."